A `529` error on requests that write data, in self-hosted Claude Managed Agents on Docker Compose, calls for an immediate check of Docker's disk, for instance with `df -h` on Linux. Session volumes and the database live on that same disk. Once it is full, PostgreSQL can stop within minutes, after which reads fail as well. When the check shows free space, the server might simply be under load, so retry the request.